"Always ask" is a connector permission level on Claude Enterprise custom roles. Tools at this level stay available, but members confirm each call, and "Always allow" is removed from their personal approval menu for those tools. The level affects scheduled tasks: ones that run in the cloud may wait for approval or finish without the tools. Scheduled tasks on a member's computer, other than Claude Code routines, behave the same way once Claude Desktop is up to date.